**A friend told me the 1Password connector for Claude isn't fully released yet and that there's a waitlist. Is that true, and where would I sign up?**

Your friend is right. The 1Password connector is in early access with the Claude Duet research preview, and for now it is available only in Claude Duet. To get access, join the Claude Duet waitlist at https://claude.com/product/claude-duet. The waitlist is for Claude Duet, the product that the connector links to your 1Password account so that it can request saved logins when a task reaches a sign-in page.